`GET /v1/compliance/apps/projects/{project_id}/attachments` is the List project attachments endpoint of the Claude Compliance API. Given the ID of a project in the `project_id` path parameter, it lists what is attached to that project. Two kinds of attachment appear in the result: files and project documents. The listing includes the ID of every attached file and of every attached project document that it returns.

```
GET /v1/compliance/apps/projects/{project_id}/attachments
```